Three format checks catch a malformed JSON Web Token (JWT) before a Zoom Windows Meeting SDK app tries to authenticate with it. The length must be at least 100 characters, the first three characters must be `eyJ`, and the dot count must equal two, which gives three parts. A token failing any check is rejected with a message on `std::cerr`, such as this one for the dot count:

```cpp
if (dotCount != 2) {
    std::cerr << "JWT token should have 2 dots, found: " << dotCount << std::endl;
    return false;
}
```

The Zoom plugin for Claude, in `anthropics/knowledge-work-plugins`, packages these checks as `ValidateJWT(const std::wstring& jwt_token)` in its authentication guide.